While scanning a sales dashboard in Chrome, Anika, a regional manager, spots numbers she wants turned into a report. Normally she would jot a reminder, download the files, and later describe the whole dashboard from memory.

Claude Cowork in the cloud lets her begin on the spot. She clicks the Claude icon in the Chrome toolbar, and the Claude in Chrome side panel starts a Cowork session directly while the dashboard is in front of her. Because cloud sessions follow her Claude account, she can then open that same session in the Claude Desktop app and work with the downloaded files there. The side panel is available on all paid plans (Pro, Max, Ultra, Team and Enterprise). If her company is on Enterprise, an owner needs to enable both Claude in Chrome and Cowork in the cloud.